# How to plan your time in AI Fluency for Builders

AI Fluency for Builders on Claude Academy runs about 3 hours and is listed at 9 lessons and 1 quiz. These steps take you from setup to the badge.

1. **Line up an AI tool.** Hands-on practice is easier with one available, and the course recommends it. You will see Claude.ai in the examples, and any other AI assistant works as well.

2. **Look over the six modules.** In order, they are:
   - Introduction and AI Fluency framework (2 lessons)
   - How AI works (1 lesson)
   - The 4D framework for builders (2 lessons)
   - Discernment for builders (2 lessons)
   - Tying it all together (1 lesson)
   - Wrapping up (2 lessons)

3. **Bring your current work to the first module.** The introduction has you map what you are doing now to the 4Ds, the four competencies named Delegation, Description, Discernment and Diligence, in order to find your biggest opportunity. In the same module you learn to distinguish the inner loop from the outer loop.

4. **Keep the brief you write.** The introduction module also has you build a brief that gives AI your values, constraints and context. It is designed to be reused.

5. **Work through the middle modules.** They cover how large language models work and then apply the four competencies to builder tasks.

6. **Finish with the quiz.** Wrapping up brings the four dimensions together and offers resources for continued learning. Completing the final course quiz is what earns the completion badge.